**Designing my handler's inputs for Managed Agents webhooks**

*Our Rust codebase parses requests at the edge and passes typed values inward. I sketched a function that receives the event plus the headers and verifies them with the Claude SDK. Will that layout work?*

It has the data flow backwards. With the beta method `client.beta().webhooks().verify`, the parsed event is the output. The input is the raw request body together with the headers. Whichever function verifies a Managed Agents delivery therefore needs access to the unparsed body:

```rust
// body: the raw request body, headers: the request headers
let event = client.beta().webhooks().verify(&body, &headers)?;
```

A layout that fits your convention is to make this call the parsing step at the edge. It checks the signature and timestamp, and the event that it returns is the value you pass to inner layers.